**I'm new to Claude Code and on Windows. Guides keep mentioning `~/.claude.json` for MCP servers, but I can't find it. Where should I look?**

On Windows, Claude Code's `~/.claude.json` is at `%USERPROFILE%\.claude.json`, which is typically `C:\Users\YourName\.claude.json`. This file holds the Model Context Protocol (MCP) servers that are private to you, meaning those added at `local` or `user` scope.

One more case changes the location. If `CLAUDE_CONFIG_DIR` is set in your shell, the file is `.claude.json` inside that directory, so check that setting if the usual path comes up empty.

Servers added at `project` scope aren't in this file at all. Those are in `.mcp.json` in the project root.